**The Claude for M365 setup wizard has no field for a Foundry or Vertex gateway URL. How do I set it, and will existing users switch over?**

Until the wizard accepts these keys, you have two options for `azure_base_url` (Microsoft Foundry) or `gcp_base_url` (Vertex AI). You can edit the generated manifest URL by hand and add the key, or deliver it per user through a bootstrap endpoint.

Existing users won't move on their own. Anyone who connected before you set the key stays on their direct connection until they log out and sign in again. Warn them first: logging out of the Claude add-in deletes saved Claude for Outlook conversations and writing style, and adding a gateway hides their earlier Excel, PowerPoint and Word conversations from chat history.